Raw data, not a summary, is what an agent tool should give back. A builder specifying the tool writes down which data the agent needs and has the tool return that data as it is, without summarizing it first. This instruction appears in Anthropic's single-agent-loop-kit on GitHub, a starter kit for folding subagents into skills and tools of one main agent, under the "Returns" field of the template `skill/templates/tool_spec.md`.